The Claude Approvals starter policy "Let Claude approve when Code Review passes" has two rules for GitHub pull requests. The first asks for two people on a change, and its `override` lowers that to one and lets Claude approve when `claude/code_review` reads `pass`. The second asks for two people on a change under `.claude/`. As written, the file starts in observe mode, where the check shows what the policy would decide.

```yaml
# .claude/approvals.yml
version: 1
mode: observe
rules:
  - purpose: "A change takes two people. When Claude's review passes, one is enough and Claude approves."
    paths: ["**"]
    verdict: { claude: comments, seats: 2 }
    override:
      - { if: "claude/code_review = pass", verdict: { claude: approves, seats: 1 } }
  - purpose: "A change in a .claude folder takes two people."
    paths: ["**/.claude/**"]
    nested: inherit
    verdict: { claude: comments, seats: 2 }
```